**Does giving Claude a zoom tool really improve chart reading, or is it marginal? Numbers, please.**

Accuracy more than doubled. The Claude Cookbook zoom tool, which crops a requested region from the full-resolution image and returns it magnified, was measured on Chartography, a public Surge AI benchmark of 100 chart-reading questions over dense, real-world charts.

| Model | No tool | Zoom tool | Change |
|---|---|---|---|
| `claude-fable-5` | 29% | 73% | +44 points |
| `claude-sonnet-5` | 13% | 44% | +31 points |

These were single-pass measurements against the public Claude API on 2026-07-18. Every question was asked twice per model, once with the tool and once without, and a model judge graded the free-form answers per the dataset card. The gain costs extra tokens.